A sync job that refreshes claude.ai projects only when `updated_at` moves can end up holding stale tags, because changing a tag might leave that timestamp untouched. The Compliance API for Claude Enterprise offers another signal in the Activity Feed. It identifies the changed tag keys by ID alone, with neither the key's text nor any value included. The activity to watch for is `claude_project_tags_updated`.